`/law-student:case-brief`, `/law-student:irac-practice` and `/law-student:outline-builder` are three entries in the capability list that Anthropic's law-student plugin (claude-for-legal repository) shows after setup. The first takes a court opinion and briefs it in the format the student actually uses for class. The second grades an IRAC essay on structure, issue-spotting, rules, analysis and organization, and does not rewrite it. The third builds or extends a class outline iteratively, in the student's format.